Grouping dead models by the day they stopped working seemed tidy to a developer at a brewery-inventory startup. His lookup table sends everything that ended on July 21, 2025 to `claude-opus-4-8`. That group includes the label-copy writer's `claude-3-sonnet-20240229`.

The date is right, but the target differs from Anthropic's recommendation. Claude Sonnet 3 was deprecated on January 21, 2025 and retired on July 21, 2025, on the same schedule as Claude 2 and Claude 2.1. Replacements are assigned per model, though. Claude 2 (`claude-2.0`) and Claude 2.1 (`claude-2.1`) map to `claude-opus-4-8`, while Claude Sonnet 3 maps to `claude-sonnet-5-5`.

To follow the recommendations, the table should be keyed by model ID, with `claude-3-sonnet-20240229` pointing to `claude-sonnet-5-5`. The dates apply to Anthropic-operated platforms such as the Claude API. Partner-operated platforms set their own.